An operations head has been put in charge of integrating a company her employer plans to buy. She asks the deal team for one number: how much benefit the combination has to deliver in the first year so that earnings per share do not fall.

In the merger-model skill, which belongs to the investment-banking plugin in Anthropic's anthropics/financial-services repository, that number is called breakeven synergies. Step 6 gives the instruction in one sentence: "Calculate the minimum synergies needed for the deal to be EPS-neutral in Year 1." Synergies are the revenue and cost benefits expected from combining the companies. EPS-neutral means that earnings per share are neither accreted (raised) nor diluted (lowered). The test applies to Year 1 specifically, not to a later year. The result appears in the breakeven analysis of the Excel workbook that the skill produces.